The compliance matrix in the grant-rfp-writer skill, from Anthropic's Small Business plugin, is a table that maps every requirement in a solicitation to the part of the response that answers it. It has five columns, shown here with two sample rows:

```
Req    Source        Requirement                     Answered in    Status
L-3.1  Sec L p.14    Technical approach, ≤10 pages   Vol I §2       Draft
L-4    Sec L p.16    SF-33 signed                    Vol III        Not started
```

Every row gets a status. The skill's drafting reference warns that a requirement with no row is the one that gets missed, and that evaluators are usually required to reject rather than allowed to overlook.